Inspect, Ramp's internal background agent, is link-based and multiplayer, according to CTO Rahul Sengottuvelu. He said in Anthropic's "Office Hours with Boris Cherny" interview that every PR (pull request) now comes with its own VM (virtual machine), which keeps running for a little while so people can take over sessions and collaborate. Sometimes people feel the urge to move back to local development. Ramp has tried to answer that by giving Inspect the additional tool, repo or dependency that lets them stay a little further in the background, though Sengottuvelu said, "We haven't fully finished this project."